**Writing for the reader: decision records and updates in the stakeholder-update skill**

The stakeholder-update skill belongs to Anthropic's product-management plugin in the knowledge-work-plugins repository. Two kinds of document that it covers serve different readers: the Architecture Decision Record (ADR), which documents an important decision for future reference, and the stakeholder update, which reports on progress, risks and next steps.

An ADR's reader arrives later. The skill advises writing the record close to when the decision is made, not weeks afterward, and including both who was involved and who made the final call. Context should be documented generously, because future readers will not have today's context. The record should still be short, and the skill's wording is "One page is better than five." A decision that turns out wrong in hindsight may be documented as well, with a "superseded by" link added.

An update's reader needs to scan. The skill tells Claude to keep updates scannable, with bold for key points and bullets for lists. An executive update should be under 300 words and should be framed in terms of outcomes and goals, not activities and tasks. An engineering update can run longer, but it should still be structured for skimming.

Order matters along with length. According to the skill, the most common mistake in stakeholder updates is burying the lead, so an update starts with the most important thing. When there is bad news, it goes first and is not hidden after the good news.